# Decision guide: schedule time and async tools for a recurring agent

A scheduled deployment in Claude Managed Agents (beta, header `managed-agents-2026-04-01`) starts agent sessions from a cron schedule. These questions help settle two of its settings.

**Must the job run exactly once per day?**
Avoid 1–3 AM local time, or set the timezone to UTC. Schedules match the local clock literally, so a time that is skipped when clocks spring forward (2 AM, for instance) does not trigger, and a time repeated when clocks fall back triggers two executions. An overnight local slot suits only a job that can absorb a missing or doubled run.

**Should the sessions use async tools?**
Weigh the cost across the schedule, since async tools can add runtime and token costs to every run. To opt in, set `async_tools` at create or update time. Java and PHP name the field `asyncTools`, while C# and Go use `AsyncTools`. In Python:

```python
client.beta.deployments.update(
    deployment.id,
    async_tools={"type": "enabled"},
)
```

**Do the agent's models support them?**
Enabling the option makes the API check the agent's models, and an unsupported model causes a 400 error. The same check runs if you change the deployment's agent while async tools are on.

**Does the change need to affect a session already running?**
A deployment update will not do that. Sessions take a copy of `async_tools` when they start, so the next run is the first to see a new value.

**How is the option turned off?**
Send `{"type": "disabled"}`. A request with `null` is rejected with a 400 error.